MIP labels, the Microsoft Purview sensitivity labels that classify files (Confidential, for example), are a beta feature of Anthropic's Compliance API. The beta is for Claude Enterprise organizations, and there is nothing to turn on. It doesn't reach every such organization. Those on a HIPAA-ready Enterprise plan don't get labels, and neither do those with zero data retention; these two are examples rather than a complete list of exclusions.